**How a subagent's report is reviewed in auto mode**

Reviewing a subagent's final message after the fact was how Claude Code's auto mode worked until version 2.1.271, dated September 14, 2026. That release moved the review onto the act of reporting itself. A subagent returned its results to the caller through a call made for that purpose, and the safety classifier examined that call. This dedicated call is known as the hand-back call.